Three things can keep the command in Claude Code's `apiKeyHelper` setting from delivering an API key: it can exit with an error or time out, it can leave stdout empty, or it can print something other than the key. With no key available, the request goes to the API carrying a placeholder credential and is rejected with HTTP `401`. Claude Code shows a terminal panel that says which of the three occurred, and it reports the problem with the message `Your apiKeyHelper script is failing`.